**Turning an external OIDC identity into a Claude API access token**

When a workload holds a JWT from an external OIDC issuer and needs an Anthropic OAuth access token, something must decide whether that verified JWT qualifies and which target the token is minted for. In the Claude API, that job belongs to a federation rule (object type `federation_rule`). The token it produces never spans several workspaces: its scope is exactly one workspace where the rule is enabled. For rules enabled in multiple workspaces, selecting that workspace is up to the caller during the token exchange.